Giving programmable equipment a standard way to describe its measurements, settings and safety limits is the aim of a research preview that Anthropic, as of November 12, 2026, said it was developing. Anthropic pointed to this work because operating equipment is something its Claude for Manufacturing plugin does not do. The research preview is called the Model Hardware Standard.